OTel is the short name for OpenTelemetry, the standard that both the Claude API and the Anthropic SDK can use to trace work on Claude Platform. Three kinds of activity can be traced with it: requests to the Messages API, tool uses, and Managed Agents sessions. The resulting traces, each a full record of one request through a system, can be opened in whatever observability platform a team already runs. The feature has stable status.